**When the editor offers the wrong `Message`**

Lucia's Java application for a veterinary clinic already sends appointment emails and has classes of its own named `Message` and `Model`. When she adds code to ask Claude for reminder wording, her editor's auto-import lists several candidates, and the one she picks causes type errors.

With the Anthropic SDK for Java, which gives Java applications access to the Claude API, the right choices all share one package: `com.anthropic.models.messages`. Three classes used in a basic request come from it:

```java
import com.anthropic.models.messages.Message;
import com.anthropic.models.messages.MessageCreateParams;
import com.anthropic.models.messages.Model;
```

`MessageCreateParams` holds the request parameters, `Model` supplies constants such as `Model.CLAUDE_OPUS_5_6`, and `Message` is the type that `client.messages().create(params)` returns. In the file that calls Claude, Lucia chooses the entries that begin with `com.anthropic.models.messages`.